An engineer at a game studio installed the sandbox layer for a level-scripting agent, and a week later tried to change one setting. The upgrade was refused, although the first install had gone through.

The likely gap is the `release` line. Self-hosted Claude Managed Agents ships two Helm charts, one for the server and one for the sandboxes that run agent tools, and both refuse `helm upgrade` without `release`. Copy the line from `cma-server-values.yaml` into `cma-values.yaml`; its value is the release version used as the image tag. On GKE, that file sets `platform: gke`, `image.registry`, `release`, and an `egress` block for network access. The first three look like this:

```yaml
platform: gke
image:
  registry: us-docker.pkg.dev/my-project/cma
release: 1.2.3
```

With the `egress` block added, install from the top directory of the extracted release archive:

```bash
helm install cma kubernetes/chart --namespace cma -f cma-values.yaml --wait
```